A beekeeping co-op's hive-log assistant, written in PHP, holds a Claude API key that isn't scoped to one workspace. The developer wants to state the workspace once and have every request carry it, including the ones sent by the SDK's tool runner and by the Managed Agents methods.

In the Claude API PHP SDK, that job belongs to a middleware: a function, registered under the `'middleware'` key of the client's `requestOptions:`, that can change a request before passing it on. Have it set the `anthropic-workspace-id` header, and the header reaches ordinary calls, the tool runner and the Managed Agents methods alike.

The client's `extraHeaders` looks like a shortcut, and it is the wrong place. The tool runner and the Managed Agents methods send their own `extraHeaders`, which replace the client's, so a workspace header stored there is lost on those requests.